A marketing department head sees that his spending for last month is far higher than he remembers approving. The total tells him nothing about the cause, and he wants to see the individual charges that add up to it. His company tracks its finances in Cube.

According to the Cube Software listing in the Claude marketplace, users of the Cube MCP server can trace figures to their origin. The listing describes this as drilling "from any number to the transactions behind it." Among the server's tools is `get_drilldown_data`.

With the plugin added to Claude, he can first ask for operating expenses by department, one of the analyses that the listing names, and then ask Claude to drill into the marketing figure. The listing says his Cube permissions are enforced on every request, and that includes the drilldown.